Each time someone joins her research lab, the IT administrator emails the shared server's address so the newcomer can type it into the Claude desktop app. Typos are common.

The `sshConfigs` setting is meant for this job. It adds SSH connections to the Desktop environment selector, and administrators use it to hand shared connections to a team. The desktop app reads the key from user settings or managed settings. For managed connections, it reads from one managed source by default. She deploys an entry such as this in managed settings:

```json
{
  "sshConfigs": [
    {
      "id": "dev-vm",
      "name": "Dev VM",
      "sshHost": "dev.example.com"
    }
  ]
}
```

Lab members can then select the managed connection and set their own **Worktree folder** for it. That is the one field open to them: the app doesn't let them edit the other fields or delete the connection.